The at-least-once guarantee of the Compliance API Activity Feed comes with a condition: it describes a correctly paginated traversal. When a client of Anthropic's Compliance API pages through the feed properly, every activity is returned one or more times. With cursor-driven reads, that means continuing to request pages until `has_more` is `false`. A client that treats one response as caught up while `has_more` is `true` leaves pages unread until it finishes the loop or runs again.